**Opening a PDF stored on the user's machine**

Whether Claude can show a locally stored PDF in the live viewer depends on where the file sits. Support for local files covers paths that fall under the client's MCP roots. Claude can see which local directories are allowed, and which PDFs are available, by calling `list_pdfs`, and then hand a file path to `display_pdf` as its `url`. This path condition is set out in the `view-pdf` skill, which ships with the PDF Viewer plugin in the GitHub repository anthropics/knowledge-work-plugins.